A developer adds a room availability function to a hotel booking assistant built on the Claude API. He asks about a free room on Friday and sends one request, but no answer about Friday comes back. The response ends with `stop_reason: "tool_use"`, and he suspects a bug.

That stop reason is the expected first half of a round trip. His function is a client tool, which means it runs in his application. When Claude calls a client tool, the response carries `stop_reason: "tool_use"` along with one or more `tool_use` blocks, each a structured request to run a tool.

His code now queries the booking system and makes a second request containing a `tool_result` block with what it found. Claude then uses that result to tell the guest about Friday. Since several `tool_use` blocks can appear together, the code should look at all of them.